**Choosing between HTTP and SSE**

An administrator adding a Model Context Protocol (MCP) server to Claude for Government needs to know whether the server supports HTTP or SSE, since Claude has to communicate with it in a way it accepts. A server that supports SSE gets SSE, and one that supports HTTP gets HTTP. The choice is made while adding the connector, the link between Claude and that server, in the setting named **Transport**.